How much Claude does on its own in a Google doc, sheet, or deck is the user's decision. Someone who wants an uninterrupted run can choose "Accept all edits", where changes are applied as Claude goes. Someone who wants to approve each change keeps the default, "Ask before edits", which shows a summarized approval card and holds the edit until it is approved. Both modes are part of Anthropic's Claude for Google Workspace add-on, announced in public beta on October 6, 2026.